**Listing my search tool under `tools` guarantees that it gets called, right?**

For a guarantee, force the call with `tool_choice`, the Messages API parameter that can name a specific tool. Naming your custom search tool there makes the retrieval step run every time, so you always get to return `search_result` blocks for Claude to cite. This Python SDK example uses `claude-opus-5`, with `client` as an `Anthropic()` instance:

```python
knowledge_base_tool = {
    "name": "search_knowledge_base",
    "description": "Search the company knowledge base for information",
    "input_schema": {
        "type": "object",
        "properties": {"query": {"type": "string", "description": "The search query"}},
        "required": ["query"],
    },
}

response = client.messages.create(
    model="claude-opus-5",
    max_tokens=1024,
    tools=[knowledge_base_tool],
    tool_choice={
        "type": "tool",
        "name": "search_knowledge_base",
        "disable_parallel_tool_use": True,
    },
    messages=[{"role": "user", "content": "How do I configure the timeout settings?"}],
)
```

The `name` in `tool_choice` matches the tool's own `name`.